A developer at a construction-estimating software firm wants one inbox showing every warning, question, and reminder that Anthropic sends about flagged usage. His prototype reads a folder in the company's storage bucket and re-downloads each file hourly in case it was edited.

In Enterprise Frontier Safeguards (beta) on Claude Platform, these messages are Safety Notices. They concern Safety Cases (Anthropic's requests to investigate messages) or the whole organization. The folder is an incomplete feed, because Anthropic writes only some notices as files. The Safety Cases API lists all of them, so the inbox should draw from the API.

The hourly re-download is unnecessary as well. A notice that does become a file lands at `review-notices/<id>.json` (the Amazon S3 path), named by its `rvn_` ID, such as `review-notices/rvn_01Jt5Yw2MnQx8VbK4zRcHd6F.json`, and Anthropic never alters it.